Where a Claude Code hook places its decision in the JSON it prints depends on the event. A top-level `decision: "block"` belongs to `PostToolUse` and `Stop` hooks. The nested path `hookSpecificOutput.decision.behavior` is for hooks that fire when a tool call needs a permission decision, the `PermissionRequest` event. The path `hookSpecificOutput.permissionDecision` is for hooks that fire before a tool call executes, the `PreToolUse` event. Output handling differs again for prompt-based hooks, declared with `type: "prompt"`.